**Deciding whether an MCP App shows its export control**

Some of the places where Claude displays an MCP App don't offer file downloads. Each view (a rendered instance of the app's UI) therefore has to choose at startup between an export control and a fallback such as text that the user can copy. The choice depends on a host capability that the script reads once `app.connect()` has resolved:

```ts
await app.connect(); // app is an App from "@modelcontextprotocol/ext-apps"
const canDownload = app.getHostCapabilities()?.downloadFile;
```

A set `downloadFile` value means the control belongs on screen, and an unset one means the fallback does. Calling `app.downloadFile` where downloads aren't offered rejects with code `-32601`, `Method not found`.